Five steps separate a company name from a finished strip profile, the one-page company slide used in pitch books: gathering company information, checking which PPT template skills are available, loading the `strip-profile` skill, reviewing the slide visually, and delivering the output. The template check therefore comes ahead of slide creation, and the review comes ahead of delivery. This sequence is the workflow defined for `/one-pager`, a command in the Investment Banking plugin of Anthropic's anthropics/financial-services repository.